**Sazabi connector: log questions only, or can Claude see incidents too?**

Claude can see incidents too. Sazabi is an AI-native observability and security platform, and its connector in the Claude marketplace lets Claude look up open issues and incidents together with their root-cause analysis, which is the account of what caused each problem. The connector also lets Claude explore a user's Sazabi projects, dashboards and connected data sources. A user could therefore ask Claude which incidents are open and what caused them, or ask which data sources are connected to Sazabi, as well as asking questions about logs.